**Sharing a project and sharing a chat are separate acts in Claude**

In classic projects on Claude Team and Enterprise plans, access to a project and access to a conversation travel by different routes.

A project reaches a colleague in one of two ways. If it is public, any member of the organization can locate it by browsing or searching the Organization tab of the Projects section and can start a chat there. If it is shared with a colleague, that person receives an email naming the project and the permission level granted, and finds it under the "Shared with you" tab in Projects.

Chats within a project are not shared by default. Even in a public project, your conversations stay closed to other members until you share them by hand. Three controls manage a chat's sharing:

| Goal | Action |
|---|---|
| Share a chat | Click "Share" in the chat's upper right corner, then "Share" in the pop-up to create a shareable link. |
| Add later messages | Open the "Share" menu and click "Update" next to "New messages since last shared". |
| Stop sharing | Open the "Share" menu, click the visibility dropdown and switch from "Shared" to "Private". This disables the direct link. |

The link points to a snapshot, a copy of the chat as it stood at the moment of sharing. It contains all messages sent up to then, along with any artifacts. Suppose you share a chat after ten messages and then send five more. The snapshot holds the first ten, and the other five stay private until you click "Update".